**`access_denied`: the causes on the person's side**

`access_denied` in Claude Platform OAuth linked billing (beta) follows a click on **Cancel** on an approval screen. It also follows a click on the return-to-app button when the approval page had no organization to offer, which happens if:

- the person holds neither the Admin nor the Billing role in any Claude organization
- the app is live and is owned by the person's only organization
- the user profile sent is linked to an organization the person can't approve for (`user_profile_already_linked` might come back instead)
- all of the person's organizations are of a kind that can't link